**`notifications/subscriptions/acknowledged` (MCP 2026-07-28)**

`notifications/subscriptions/acknowledged` is a notification that the server sends in the Model Context Protocol (MCP) 2026-07-28 specification. Its schema type is `SubscriptionsAcknowledgedNotification`. The message does two jobs. It acknowledges that a subscription requested with `subscriptions/listen` has been established, and it reports which notification types the server agreed to honor on that subscription.

```typescript
interface SubscriptionsAcknowledgedNotification {
  jsonrpc: "2.0";
  method: "notifications/subscriptions/acknowledged";
  params: SubscriptionsAcknowledgedNotificationParams;
}
```